Group mappings is a page in the Claude for Government organization admin portal that maps directory groups to seat tiers and roles. With mappings in place, users who are added through the directory land in the right place automatically. The Group mappings tab is not always visible: it appears in the navigation only when it applies to the organization.